**Memo to a new teammate: three ways a mounted repository is named**

Welcome. Our Go service starts Claude Managed Agents sessions (beta) that work on GitHub code, and newcomers tend to mix up a repository's URL, its mount path and its resource ID.

The **URL** says which repository to mount. The **mount path** says where it shows up inside the session. We supply both when the session is created, in the `Resources` field of the params for `client.Beta.Sessions.New`:

```go
session, err := client.Beta.Sessions.New(ctx, anthropic.BetaSessionNewParams{
    Agent:         anthropic.BetaSessionNewParamsAgentUnion{OfString: anthropic.String(agent.ID)},
    EnvironmentID: environment.ID,
    VaultIDs:      []string{vault.ID},
    AsyncTools: anthropic.BetaManagedAgentsSessionAsyncToolsParamsUnion{
        OfEnabled: &anthropic.BetaManagedAgentsSessionAsyncToolsEnabledParams{},
    },
    Resources: []anthropic.BetaSessionNewParamsResourceUnion{
        {
            OfGitHubRepository: &anthropic.BetaManagedAgentsGitHubRepositoryResourceParams{
                URL:                "https://github.com/org/repo",
                MountPath:          anthropic.String("/workspace/repo"),
                AuthorizationToken: "ghp_your_github_token",
            },
        },
    },
})
```

Only `MountPath` is wrapped in `anthropic.String`. The URL and the token go in unwrapped.

`Resources` is a slice, so a task that touches two codebases still fits in one session. Add an `OfGitHubRepository` element for each, say `/workspace/frontend` and `/workspace/backend`, and give each element its own `AuthorizationToken` field.

The **resource ID** is the one we never write ourselves. `client.Beta.Sessions.Resources.Update` addresses a mounted repository by this ID and by neither of the other two names. We obtain it by listing:

```go
listed, err := client.Beta.Sessions.Resources.List(ctx, session.ID, anthropic.BetaSessionResourceListParams{})
if err != nil {
    panic(err)
}
repoResourceID := listed.Data[0].ID
```

Index `0` means the first resource in the list. In a session with two mounts, confirm that you have the entry you intend before you use its ID.